**Finding the exact scopes for a Zoom Video SDK call**

Before implementing a call such as `GET /videosdk/sessions`, a developer should look up its exact scopes on the operation's page in the Zoom API Hub. The reason is that each operation defines its own scope names, and these are frequently granular. This advice comes from `video-sdk-api.md`, the Zoom Video SDK endpoint inventory in the partner-built Zoom plugin's `rest-api` skill.